Advisers who help families sell their businesses want valuation workbooks from an agent. Their developer plans to ship with just a task sentence and add quality standards in a later release.

That order does not work for outcomes in Claude Managed Agents (beta), the feature that lets an agent iterate until its work meets a stated target. The rubric is required. It is a markdown document describing per-criterion scoring, and the grader evaluates the agent's artifact against it.

A rubric for a discounted cash flow (DCF) model can group bulleted criteria under five headings, shortened here to one criterion each:

```markdown
# DCF Model Rubric

## Revenue Projections
- Projects revenue for at least 5 years forward

## Cost Structure
- COGS and operating expenses are modeled separately

## Discount Rate
- WACC is calculated with stated assumptions for cost of equity and cost of debt

## Terminal Value
- Uses either perpetuity growth or exit multiple method (stated which)

## Output Quality
- Key assumptions are on a separate "Assumptions" sheet
```

The markdown is passed in the `rubric` field of `user.define_outcome`.